**Q: Before I try the breaking-change tool in anthropics/terraform-provider-anthropic on my laptop, can you confirm it doesn't apply anything? I believe it only validates and plans.**

That's correct. tfcompat, the breaking-change check in `tools/tfcompat/`, runs offline and applies nothing. What it does is build the Anthropic Terraform provider from the base and from the head of a change, then run Terraform's validate and plan on the same configurations under both builds. It compares the results and fails if the head rejects, replaces, or changes something that the base did not. At no point in that process does it apply a plan, and the whole comparison is done offline.